Late or out-of-order delivery is possible for user profile events in the Claude API's organization webhooks beta, which Anthropic doesn't currently send. A handler should therefore base its decision on the profile's current state, fetched with the event's `data.id`:

```
GET /v1/user_profiles/{id}
```

If that request returns a `404`, the profile has been deleted. In Go the method is `client.UserProfiles.Get()`, in Python `client.user_profiles.retrieve()`, in TypeScript `client.userProfiles.retrieve()`, and on the command line `ant user-profiles retrieve`.